**Seeing a local server's errors without Claude Desktop**

To find out whether a file-access server that is missing from Claude Desktop reports errors of its own, start it directly from a command line and read the output. For the MCP (Model Context Protocol) Filesystem Server, the tool is `npx`, followed by the pinned package and the allowed directories. Use the same username that appears in your `claude_desktop_config.json`. On Windows, run:

```powershell
npx -y @modelcontextprotocol/server-filesystem@2.4.1 C:\Users\username\Desktop C:\Users\username\Downloads
```

The macOS and Linux form is:

```bash
npx -y @modelcontextprotocol/server-filesystem@2.4.1 /Users/username/Desktop /Users/username/Downloads
```